**Small thing that bugs me: every Claude Managed Agents event type I've seen has a dot in it, but `event_delta` doesn't. Typo?**

It's spelled correctly. Persisted events in Claude Managed Agents name their types as `{domain}.{action}`, which gives you strings like `agent.message` and `session.status_running`. The two preview types from the event deltas beta, `event_start` and `event_delta`, are the exception to that convention and use no dot. If your router picks a handler by splitting the type on `.`, add explicit cases for those two strings before the split. They also differ from persisted events in their fields: neither has its own `id` or `processed_at`, and they carry only the `id` of the event they preview.